What users should see while Claude works decides which display feature to pick. If they should read the reasoning, show a summary of the thinking. If they need just the notes Claude writes between tool calls, use progress updates. A third case is a streaming app where people sit through the thinking with nothing to read and a brief status line is enough. That case calls for thinking titles, in beta on the Claude Messages API.